**Symptom guide: a model you added behaves unexpectedly (self-hosted Claude Managed Agents)**

Each symptom below traces to a field of the model's entry in `models.settings`, the settings-file map that changes the server's model catalog.

**Model calls use `max_tokens` of `64000`, which nobody chose.**
That is the default for an added model. It doesn't apply when the ID is a known model's ID followed by a hyphen and more text. The same pattern decides whether `fast_supported` is mandatory: an ID that matches can leave it out, and any other added ID must set it. Write an explicit `max_tokens` within the model's output limit if the default doesn't suit.

**Sessions run at an effort level the agent never asked for.**
An agent that names no effort level gets the model's `effort_default`. That value must be among the entry's `effort_levels`, whose choices are `low`, `medium`, `high`, `xhigh`, and `max`. With `effort_supported: true`, you supply `effort_levels` if the model has no built-in levels, and `effort_default` if it has no built-in default.

**The model rejects requests that force a tool call.**
The server forces one tool only to run a `web_search` or `web_fetch` call. Setting `forced_tool_choice_supported: false` stops it from ever forcing a tool on that model.

**Every turn fails in certain sessions, and turning a field off didn't help.**
Check whether those sessions received a `system.message` event while `system_message_supported` was `true`. If the inference provider refuses a `system`-role message on the model, all later turns of such a session fail, and they continue failing after the field is `false`. Confirm the provider's support on that specific model before setting `true`.